A consultancy's staffing bot puts people on Claude Enterprise teams, and its log shows a mix of 404 and 400 failures. The developer currently retries them all, and they keep failing.

These errors from the Admin API's `POST /v1/organizations/rbac_groups/{rbac_group_id}/members` endpoint, which adds a member to a group, have identifiable causes:

- **404:** the user isn't a member of any of the enterprise's organizations. A person who hasn't joined yet gets groups through `rbac_group_ids` on invite creation.
- **400, duplicate:** the user is already in the group.
- **400, `scim` group:** the group was provisioned by the identity provider, and its membership is managed there.

Because two cases share status 400, the bot can tell them apart with reads. The group's `source_type` shows whether it is `scim`, and the group's member list shows whether the user is already present.